`/product-legal:marketing-claims-review [copy]` is the marketing claims review command of the Product Counsel Plugin in Anthropic's claude-for-legal repository. It takes marketing copy as its argument and reviews it with a claims taxonomy, a scheme of five claim types: puffery, factual, comparative, implied and absolute. Marketing teams are its intended users, for claims review before ship.

```
/product-legal:marketing-claims-review [copy]
```